**A greenhouse controller that names servers after their address**

To save setup time, a greenhouse monitoring app labels each connected tool server with its host and port, and leaves the label blank when the installer skips a field. It reaches those servers through the MCP connector, which takes a list of named servers in the request. On Claude Sonnet 5.6, these requests come back with a 400 error.

Claude Sonnet 5.6 rejects an MCP server name in three cases: the name is empty, it is too long, or it contains an unsupported character. The colon in `localhost:8080` is one such character. The 400 error gives the limits, so reading it shows what the app's naming must satisfy.

Short names built from ASCII letters, digits, hyphens and underscores, like `example-mcp`, need no change. Generating labels such as `greenhouse-3` or `sensor_hub` avoids the error.